**Q: Org-scoped key, `ant` CLI. Can I pass the workspace by name, like "Engineering"? And must it go on every command?**

The value must be a `wrkspc_...` ID, not a name. A personal or service account key that is scoped to the organization needs you to specify the workspace that the command runs in. You don't have to repeat it each time: set the `ANTHROPIC_WORKSPACE_ID` environment variable, and the CLI reads it automatically. The alternative is the `--workspace-id` flag, as in this Claude API request to `claude-opus-5-6`:

```bash
ant messages create \
  --workspace-id wrkspc_01... \
  --model claude-opus-5-6 \
  --max-tokens 1024 \
  --message '{role: user, content: "Hello, Claude"}'
```

Replace `wrkspc_01...` with your workspace's full ID.